A corporate paralegal needs a board approval for a bank signatory change, but Claude has paused because it has no earlier document to match. The only one she can find concerns stock options.

That document is enough. The written-consent skill, in the corporate-legal plugin of Anthropic's claude-for-legal repository, offers two ways past its no-precedent stop. The first is to paste or upload any recent unanimous written consent (UWC) from the company, in any category, because only the format is extracted, not the substance.

The second is to say "draft from a generic template anyway — I'll adjust the formalities myself". The skill reserves this for users who know they will rework the resolution language, recital style and authorisation block by hand before circulation. The choice must be stated explicitly and is never inferred. Claude is told not to proceed until the user explicitly picks one path.